## One collector credential for all Claude Code sessions

Reusing the inference token can't authenticate telemetry from Claude Code sessions that run outside the organization's Enterprise Admin Console connection, because they have no such token. A script that supplies headers covers them, since its headers accompany the OpenTelemetry data of every session. An `Authorization` header from the script takes the place of any reused token. Administrators configure it as the **OTLP headers helper script** and must install it on each computer. A computer that doesn't accept the organization's commands won't run it.